During code review at a bike-share operator, a reviewer sees a Terraform provider block that names only the platform and the region. Its author assumed that the AWS account number could be left out because his AWS credentials already imply it, and he planned to add the workspace later.

The reviewer is right to send it back. For Claude Platform on AWS, the Anthropic Terraform provider requires four arguments, and none is optional: `platform`, `aws_region`, `aws_account_id` and `workspace_id`. A complete HCL block looks like this:

```hcl
provider "anthropic" {
  platform       = "aws"
  aws_region     = "us-west-2"
  aws_account_id = "123456789012"
  workspace_id   = "wrkspc_01AbCdEf23GhIj"
}
```

The account number has a job of its own: the provider stops unless the AWS credentials that it signs with belong to that account. The `workspace_id` value comes from a workspace that already exists, and `aws_region` is that workspace's AWS region.